**Appending turns to a Claude message list in Python**

Because the Anthropic API keeps no history, an application has to add each new turn to its own list, in the right format. A small function per role makes that easier: one wraps text as `{"role": "user", "content": text}`, the other wraps Claude's reply as `{"role": "assistant", "content": text}`, and both append the result to `messages`. They are defined in the developer's own Python code as `add_user_message` and `add_assistant_message`:

```python
def add_user_message(messages, text):
    messages.append({"role": "user", "content": text})

def add_assistant_message(messages, text):
    messages.append({"role": "assistant", "content": text})
```